Ask Claude Cowork in the cloud to draft an update for your manager, and it already knows from earlier chats who that is and how they like updates written. Details from that task then flow back to later chats. A Cowork session running locally on your computer gets none of this. On Pro, Max, and Ultra plans, the Claude Duet research preview likewise knows about you from the first message and contributes what it learns. All of these draw on one feature, Claude's memory.